**Reserved MCP server names in Claude Code**

Reserved names belong to Claude Code's built-in Model Context Protocol (MCP) servers and include `workspace`, `claude-in-chrome`, `computer-use`, `Claude Preview`, and `Claude Browser`. The last two both name the server used by the Claude Code desktop app's preview pane. A server in your configuration that uses a reserved name is skipped at load time, with a warning asking you to rename it. Adding one on the command line is rejected with an error:

```bash
claude mcp add --transport http workspace https://mcp.example.com/mcp
```